Reasoning piles up over a long session in a structural-engineering homework helper written in Go. After Claude refuses one question and a different model takes over, the developer plans to wipe the thinking from every past turn, unsure that the new model can read it.

That sweep isn't needed. The helper uses `betafallback.BetaRefusalFallbackMiddleware()`, the beta client-side fallback middleware that retries refused requests on listed models. In history turns with no `fallback` block (the marker of a handover between models), the middleware passes thinking blocks through unchanged, in every SDK that has it. The Claude API then drops whichever ones the fallback model can't read.

The turn that does contain a `fallback` block is handled differently. Go, C#, and Java remove its thinking blocks before the last `fallback` block, while Python, TypeScript, Ruby, and PHP developers leave those out themselves.